Choosing a model for an agent that needs reusable domain expertise in Claude Managed Agents (beta) means picking from a fixed list. The Haiku options are `claude-haiku-5-5` and `claude-haiku-4-5-20251001`. For Sonnet there are `claude-sonnet-5-6`, `claude-sonnet-5-5`, `claude-sonnet-5`, and `claude-sonnet-4-6`. Opus contributes `claude-opus-5-6`, `claude-opus-5-5`, `claude-opus-5`, `claude-opus-4-8`, `claude-opus-4-7`, `claude-opus-4-6`, and `claude-opus-4-5-20251101`. The remainder are `claude-fable-5-2`, `claude-fable-5-1`, `claude-fable-5`, `claude-mythos-5-2`, `claude-mythos-5-1`, `claude-mythos-5`, and `claude-mythos-preview`. Every one of these models supports the filesystem-based feature called skills.